**I tuned `effort` on my agent, then overrode the session's model to `claude-sonnet-5-6`. The tuning still applies, right?**

It doesn't. In Claude Managed Agents (beta), `effort` lives inside the agent's `model` object, and a `model` override in `agent_with_overrides` swaps out that entire object. With `"model": {"id": "claude-sonnet-5-6"}` and nothing else, the session runs at the default effort level of `claude-sonnet-5-6`, whatever the agent had configured. To get a particular level, put `effort` inside the override's `model` object, alongside `id`. Choose a level that the overriding model supports, because an unsupported one returns a 400 error. If you want the agent's model and effort unchanged and only need to alter something else, such as `system`, omit `model` from the override and the session inherits it.